`-key-file -`, `-base-url`, and `-env` are the flags common to the `cma-server-admin` key commands (`list-keys`, `revoke-key`, `mint-key`) used in a database restore of self-hosted Claude Managed Agents. `-key-file -` pairs with an API key piped in by `echo "$ANTHROPIC_API_KEY" |`. `-base-url http://127.0.0.1:8400` targets the server, and `-env` takes an environment ID that begins with `env_`. The working directory is the top directory of the old release's archive.

```bash
echo "$ANTHROPIC_API_KEY" | ./cma-server-admin list-keys \
  -base-url http://127.0.0.1:8400 -env env_01595EKxaaTTGwwY3kyXdtbs \
  -key-file - -all
```